**Q: We have a handoff template we like. How do I get Claude Cowork to use it, and where does the finished write-up end up?**

Set a working folder. Drag the files you'll use into one folder and point Claude Cowork at it. For an on-call handoff, that means your handoff template, last week's brief and the runbook index. A folder for one rotation might look like this:

```
Platform / Oncall / 2026-W17
  handoff-template.md
  handoff-2026-W16.md
  runbook-index.md
```

Cowork reads the template from that folder. It then writes two things back to the same place: the handoff brief and the watch-list of items that the next on-call engineer should keep an eye on.